`thinking_tokens`, nested in a Claude Messages API response under `usage.output_tokens_details`, gives the number of tokens the model spent thinking. It is the figure to read when tuning extended thinking, the deprecated mode that sets a budget through `budget_tokens`. The budget is only a target, and a model such as Claude Opus 4.5 can stop well short of it, so the requested number does not reveal actual use. The full path is `usage.output_tokens_details.thinking_tokens`.